**Q: My Claude Code plugin writes a cache next to its scripts under `${CLAUDE_PLUGIN_ROOT}`. I thought that was the plugin's permanent home. Is it safe to keep files there?**

Not for anything that has to survive an update. `${CLAUDE_PLUGIN_ROOT}` resolves to the absolute path of the plugin's installed version, and that path changes when the plugin updates. It is meant for referring to what ships with the plugin: bundled scripts, binaries, and config files, as in `${CLAUDE_PLUGIN_ROOT}/server.js`.

Write your cache to `${CLAUDE_PLUGIN_DATA}` instead. That variable points to a per-plugin directory under `~/.claude/plugins/data/` that Claude Code keeps across plugin updates.